**`--discard-unpushed` and `--force-remove-worktree` for `claude rm`**

These two flags retry a Claude Code session deletion that `claude rm` refused. `--discard-unpushed` (v2.1.260 or later) follows a refusal caused by unpushed commits, and it discards the worktree. `--force-remove-worktree` (v2.1.268 or later) follows a refusal where Claude Code couldn't remove the worktree, and it removes the worktree directory anyway.

```bash
claude rm <id> --discard-unpushed <commit>@<worktree-id>
claude rm <id> --force-remove-worktree <worktree-id>
```

Copy the command from the `claude rm` message that offers it.